**I figured that in keyword search, the words that show up most often in my documents would matter most. Is that how BM25 scores terms?**

It's the reverse. BM25 (Best Match 25), a lexical search algorithm used in RAG systems, counts how often each query term occurs across all your documents and then assigns higher importance scores to the terms that occur less. The Claude Academy course "Building with the Claude API" uses the query "a INC-2023-Q4-011" to show the effect. The word "a" might turn up 5 times, and being common, it gets low importance. The incident ID "INC-2023-Q4-011" might turn up only once, and its rarity earns it high importance.